**Giving a friend the same home screen widget**

A user whose friend likes their Claude-made water tracker has no way to pass the widget along. The friend can instead open a chat and request a widget of their own from Claude. Sharing is not available for custom home screen widgets in Claude for Android, which Pro, Max, and Ultra plans include as a beta feature.